Negligence has five baseline elements in the claim-chart skill of Anthropic's claude-for-legal repository: duty of care, breach of duty, actual cause (cause in fact), proximate cause (legal cause), and damages. The template cites Restatement (Second) of Torts §§ 281, 328A and CACI 400, a California pattern jury instruction. Its jurisdiction caveat has two parts. Contributory versus comparative negligence regimes affect how the chart works as a defense, and some jurisdictions require physical injury for recovery of emotional distress damages.